**Q: I just installed Tribe AI's Brand Voice plugin and we have no style guide yet. I assume brand-voice-enforcement can write one for us?**

No, that job goes to a different part of the plugin. The brand-voice-enforcement skill is not for generating guidelines from scratch, which is handled by the guideline-generation skill, and it is not for discovering brand materials, which is handled by discover-brand. Enforcement is meant for content requests such as "write an email", "draft a proposal", "create a pitch deck", "write a LinkedIn post" or "write a Slack message". It also triggers on phrases like "on-brand", "write in our voice", "make this sound like us" and "this doesn't sound on-brand".